**Q: We allowlist outbound traffic on every server. What must stay open for the Claude Code self-hosted Agent Proxy?**

The standard rule for the Agent Proxy (public beta) is open outbound access, with internal ranges that sessions don't need blocked. An allowlist works as long as it keeps these paths:

- Every host and port your sessions call, including the Anthropic hosts allowed by default
- DNS
- The machine's OS update mirrors
- `claude.ai` and `downloads.claude.ai`, which install and update the proxy's Claude Code
- Any cloud services the proxy uses
- The Anthropic API on port 443

For the two `claude.ai` hosts, use a firewall that matches host names. Whichever approach you choose, keep blocking the internal ranges your sessions have no need for.